A freelance mobile developer has a first call with a client who wants Zoom meetings inside a phone app, and she wants to know which kinds of app people usually build before she asks questions. The partner-built Zoom plugin for Claude, kept in Anthropic's knowledge-work-plugins GitHub repository, helps plan, build and debug Zoom integrations. Its React Native Meeting SDK reference names four high-level scenarios:

1. A customer-facing mobile attendee app.
2. A mobile host operations app.
3. A kiosk-style controlled join flow.
4. A support or field workforce app.

Each one describes a different user and flow, so she can sort the client's idea by asking who uses the app: customers joining from a schedule, an operator starting sessions, people at a constrained device, or agents joining support calls.